Two colleagues hit two different limits in Claude Code. Aisha's company routes requests through an LLM gateway that takes more than a few seconds to return its list of models. Jonas runs a workflow that fans out to many agents, which spend most of their time waiting on model inference, and he wants more of them running at once.

Claude Code 2.1.269 added an environment variable for each case. For Aisha, `CLAUDE_CODE_GATEWAY_MODEL_DISCOVERY_TIMEOUT_MS` extends the timeout for LLM gateway `/v1/models` discovery, which defaults to 3 seconds. For Jonas, `CLAUDE_CODE_WORKFLOW_MAX_CONCURRENT_AGENTS` raises the Workflow tool's per-run concurrent agent limit. It accepts values from 1 to 256 and is meant for inference-bound fan-outs like his. He might set:

```bash
CLAUDE_CODE_WORKFLOW_MAX_CONCURRENT_AGENTS=64
```